The Scientific Problem Selection skill is uploaded in Claude.ai by opening skills and selecting Add, but an individual user may not see either of them. In that case, the user should search Settings for "Code execution" and make sure it is on. On a Team or Enterprise plan, the user should contact their team admin instead.